Notes that an agent carries across runs can be kept orderly with a few rules. Each file holds a single lesson and opens with a one-line summary. Corrections get written down, and so do approaches that were confirmed to work, each with the reason it mattered. Anything already captured in the repo or chat history stays out. An existing note is revised instead of copied, and a note that proves wrong is removed. Together, these rules make up the memory-system prompt recommended for Claude Fable 5.